**Which EFS role can delete what in a customer's Amazon S3 bucket**

Enterprise Frontier Safeguards (EFS) on Claude Platform can use a bucket that a customer holds. The Amazon S3 Terraform setup file for that bucket creates seven IAM roles, and several of them hold `s3:DeleteObjectVersion`, the action that permanently removes an object version. Each grant is confined to particular prefixes.

The media-erasure role is the narrowest. Its policy, `anthropic-media-erasure`, has two statements. `ListMediaVersions` allows `s3:ListBucketVersions`, and `HardDeleteMediaVersions` allows `s3:DeleteObjectVersion`. Both cover `media/*` and `safeguards-data/media/*` and nothing else. The policy contains no KMS statement.

Removal of transcripts and review files depends on a source identity, a purpose name that the caller sets when it assumes a role:

| Role | Source identity | Versions it can list and delete |
|---|---|---|
| transcripts | `anthropic-efs-transcripts-removal` | `transcripts/*` |
| review | `anthropic-efs-review-removal` | `review-cases/*`, `review-summaries/*`, `review-notices/*` |

Neither removal identity can read object contents. The transcripts policy has no `s3:GetObject` grant for any identity. The review policy does allow reads, but a `StringNotEquals` condition keeps `anthropic-efs-review-removal` out of its S3 write, read and `s3:ListBucket` statements.

A further check applies before a removal session starts. The trust policy of both roles has a Deny statement called `OnlyNamedRolesMayRemove`. A principal that asks for `sts:AssumeRole` with the role's removal source identity is refused unless its ARN is one of that role's named removal callers.